**Q: I assumed the Railway plugin for Claude Code only handles deployments. Am I right?**

No, deployments are one item among seven. The Railway plugin's listing on the Claude plugin marketplace says it manages services, environments, deployments, databases, object storage, networking and observability on Railway. Its example prompts show several of these areas in use. "Add a Redis cache to my project" is a request for a database, "Create an S3 bucket in the Amsterdam region" is a request for object storage, and "Set up a custom domain for my frontend" concerns networking. Observability appears in prompts such as "Show me the logs for my API service from the last hour".